Six settings levels can be reported as the origin of a Claude Tag channel's on/off state or of its session environment: `default`, `slack_channel`, `slack_default`, `slack_grid_channel`, `slack_parent_channel` and `slack_workspace`. The Anthropic Terraform provider (public beta) models each level as a read-only nested attribute. An identical set of six appears under `sources.enabled` and under `sources.environment_id` in the `anthropic_beta_claude_tag_slack_channel` data source.

```hcl
data "anthropic_beta_claude_tag_slack_channel" "example" {
  id                = "slch_..."
  include_inherited = true
}

output "enabled_level" {
  value = data.anthropic_beta_claude_tag_slack_channel.example.sources.enabled
}
```